**Q: Isn't telling Claude "you are a finance expert" just decoration? Was there ever a documented difference in the output?**

There was. The Claude documentation that served as the knowledge base for the Claude Cookbook guide "Retrieval augmented generation" (July 2, 2024) compared a financial analysis produced with a role in the system prompt against one produced with no specific role. The role-based system prompt led to a more detailed, structured and actionable analysis. In the guide's recorded evaluation, Claude 3 Haiku answered a question about this comparison and cited concrete improvements, such as flagging CAC concerns and providing strategic recommendations. Claude 3.5 Sonnet, the judge, accepted that answer as correct. The comparison reflects documentation from July 2024 and the models of that time.